# Troubleshooting: a Claude Code mod's backdrop doesn't show

A backdrop is what a mod (a Claude Code plugin with code) draws behind the conversation in the Desktop app's Code tab after calling `$.theme.set`, which needs Claude Code v2.1.319 or later. Work through these checks.

**Test setup.** Save the mod under `~/.claude/skills/`, then start a new local session in the Desktop app's Code tab.

**The call's result.** `$.theme.set` resolves with `isDrawn: true` when an app connected to the session says it draws backdrops. When `isDrawn` is `false`, read `reason` for the explanation.

**The guard in the render hook.** The `ui.render` hook for `{ component: 'Backdrop' }` is called for every mod's backdrop, and two mods can share a scene name, so it tests the plugin and the scene. In JavaScript, on v2.1.323 or later:

```javascript
on('ui.render', { component: 'Backdrop' }, async ($, e, next) => {
  if (e.props.plugin !== $.plugin.name || e.props.scene !== 'night-sky') return next(e)
  const { Box, Text } = $.ui.resolve(e)
  return Box({ backgroundColor: 'blue', children: [Text({ children: ['Night sky'] })] })
})
```

The name compared here has to match the `scene` passed to `$.theme.set`, or the hook hands the event to `next(e)` and draws nothing.

**Field names for the version.** Versions before v2.1.323 use `id` in place of `scene`, both in the `$.theme.set` call and in `e.props`. They also take `colorScheme` inside `backdrop`, where later versions take `overrideColorScheme` next to it.

**A blank `Svg`.** When the backdrop is drawn with an `Svg` element and appears blank in the Desktop app, check the markup against the backdrop `Svg` limits.